Of the four steps Claude takes on a Claude API request, three concern only the incoming message: it is tokenized, each token gets an embedding, and context is added based on nearby text. The last step is different in kind, since it generates the text that Claude returns, such as a summary. The three input-side steps are the reusable part when the same message is sent again, and they are what prompt caching stores.